To detach a Bundle from a Claude Tag channel or workspace using Terraform, destroy the resource that made the attachment, `anthropic_beta_claude_tag_bundle_target`. To stop managing a Slack workspace while its settings stay as they are, destroy `anthropic_beta_claude_tag_slack_workspace`, which leaves the stored settings in place. The two destroys therefore differ: the first changes Claude Tag, and the second only ends management. The Claude Tag API behind them is in beta for Claude Enterprise organizations only.